"Will we even be able to tell if it got better?" asks the product lead of a Claude-powered crossword-clue generator before approving a tuning effort.

The `/claude-api hillclimb` workflow, which improves a Claude app in rounds against a fixed eval, answers this with three numbers compared before round 1. They are worked out from the baseline at its actual rep count, meaning the number of repeat runs per case that the eval really uses.

1. **Noise floor** on the target metric: the half-width of the paired-difference confidence interval at the current n cases × R reps.
2. **Headroom**: the ceiling minus the baseline score.
3. **Smallest improvement worth acting on**: the gain the lead would actually make a decision over.

Laid side by side, these show whether a real win would be detectable. The noise floor must not exceed either of the other two.